**Q: I keep tweaking our `REVIEW.md`, and I have no idea whether Claude Code's reviews are getting better or worse. Is there a way to measure that?**

Yes, if you're on a paid Claude plan. Claude Code 2.1.347, released December 14, 2026, added the `/eval-builder` command in beta on those plans. It tests `/code-review`, Claude Code's review command, against your own past pull requests, so you can see whether a change to `REVIEW.md` helps.

```
/eval-builder
```

The command arrived as a beta feature. If it doesn't appear for you, check that you're on a paid Claude plan, and run `claude --version` to confirm that you have 2.1.347 or later.